**Runbook author asks:** Our playbook says "on `budget_reached`, bump the cap and move on." Is there a case where that step can't work?

**Answer:** There is one your playbook should cover. If a budgeted Claude Managed Agents session (beta) comes to include usage from a model with no list price, the budget can no longer measure spend. The session can pause with `stop_reason` `budget_reached`, and any change to the budget, including a raise, is rejected. Removing the budget resumes the session. In Python:

```python Python
unbudgeted_session = client.beta.sessions.update(session.id, budget=None)
```

Flag the trade-off for whoever runs that step: removal is one-way for sessions. The session continues with no cap, and trying to add a budget back returns a 400 error.